**Q: We're an Australian shop. Am I right that the month-end close workbook will write "AUD" in front of amounts rather than just a dollar sign?**

A: Yes. The close packet format for the month-end-prep skill in Anthropic's small-business plugin tells Claude to format P&L amounts as currency using the business's ISO code, never a bare symbol. If your currency is AUD, that code is what appears. The Close Packet Format Reference gives these number formats as examples:

```
"AUD "#,##0.00
"GBP "#,##0.00
"USD "#,##0.00
```

The rule against bare symbols covers USD and GBP businesses as well, so they get a code too. Negative values on the P&L sheet are shown in red.